"If the command ran on our box, how does the model know what it printed?" A junior developer asks this while watching a build-failure triage agent quote a compiler error that came from a local container.

In self-hosted Claude Managed Agents, a worker runs the agent's shell and file tools in your sandbox, while the model runs at Anthropic or at a provider that you choose. Your server links the two. For each model call, it sends the conversation so far to the inference provider, and that conversation includes tool inputs and tool results. The command that the agent issued is a tool input. The compiler output is a tool result. Both travel with the calls that follow.

By default, the recipient is the Claude API. With another inference provider configured, the conversation, tool inputs and tool results go to that provider.